**New to this. When people say Rogo does "research," what does it look at?**

Rogo researches companies and industries, and its Claude Marketplace listing names four things it analyzes: markets, competitive landscapes, business models and key trends. The stated purpose of that analysis is to support investment and advisory work. An advisor studying an unfamiliar industry, for instance, could use Rogo to examine the market, the competitors in it and how the companies there make money. Rogo is a finance research platform powered by Claude.